Before approving a broader rollout of AI tooling, a director at a large manufacturer raises two worries in a steering meeting. He fears that the plan removes people from important decisions, and he doubts that advice about AI development was written with a big company's oversight rules in mind.

His colleagues can point him to the AI-native SDLC playbook on Claude Academy. The AI-native software development lifecycle (SDLC) that it describes keeps human judgment central to the process, which speaks to his first concern. On his second, the approach takes into account the governance and regulation requirements of large enterprise organizations. The playbook also lists documentation for the controls a platform team sets up, including Claude Code permissions, sandboxing and monitoring, so the director can review those items alongside the proposal.